**On Claude for Government, does our telemetry collector get every prompt and tool input from the Office add-ins, like any custom collector does?**

Not automatically. A custom OpenTelemetry collector for Claude for M365 normally receives spans without allowlist filtering, including prompt content, tool inputs and outputs, and document references. The rule changes when the collector is delivered through an administrator-managed settings document, and Claude for Government delivers its collector that way. Such a collector is sent only the content categories that the settings document selects. To know what will arrive at your endpoint, check which categories are selected there. Selection can also add content: the text of Claude's chat replies, otherwise left out, is included when the settings document selects it.